# How to deploy Claude for Outlook to an organization

Claude for Outlook is an Outlook add-in that is generally available on Pro, Max, Team, and Enterprise plans. It requires Exchange Online through Microsoft 365. An organization admin can roll it out centrally with these steps.

1. Sign in to the Microsoft 365 Admin Center at https://admin.microsoft.com. Go to Settings, then Integrated apps.
2. Search Microsoft AppSource for "Claude for Outlook".
3. Deploy the add-in, either to the whole organization or to specific people.
4. Grant Microsoft Graph admin consent, so that users are not each prompted individually.

An admin role activated through Microsoft Entra Privileged Identity Management is not recognized on the Integrated apps page, so use an account that holds the required role as permanently active.

## A setting you can leave alone

The admin center has a setting that lets users access the Office Store, which Microsoft has renamed Microsoft Marketplace. Deployment does not depend on it. Microsoft states that the setting does not apply to Outlook add-ins, so it can stay off.

## What to tell your team

Once the add-in is installed, each person opens Outlook, opens any email, selects the Claude button, and signs in with their Claude credentials. The button sits in a different place in each Outlook client.

## If nothing shows up

Allow 72 hours after deploying from the store. If people still do not have the add-in at that point, deploy it from the manifest file instead. The manifest is available at https://pivot.claude.ai/manifest-outlook.xml, and you upload it on the same Integrated apps page through Upload custom apps, then Office Add-in.